# A conversation about a long-running session

Two engineers are looking at a Claude Managed Agents session that has a GitHub repository mounted as a `github_repository` resource.

**Ines:** We issued a new GitHub token this morning. Do we have to abandon this session?

**Tomasz:** No, the token can be rotated while it runs. In the TypeScript SDK the call is `client.beta.sessions.resources.update(resource_id, {session_id, authorization_token})`.

**Ines:** I never stored the `resource_id`.

**Tomasz:** It was in the session creation response, and `resources.list()` gives it to you too.

**Ines:** Will that listing show which token is set now? I'd like to compare.

**Tomasz:** It won't. The `authorization_token` is never echoed in API responses.

**Ines:** Then I'll ask the agent to print it from the container.

**Tomasz:** There is nothing to print. The token is never placed in the container, so code running there can't read or exfiltrate it, even code the agent writes.

**Ines:** Fine. While I'm updating the resource, can I point it at our other repository?

**Tomasz:** That part is fixed. Repositories are attached for the lifetime of the session, and changing which ones are mounted takes a new session. If the work needs both, give the new session two entries in `resources`, one for each repository.

**Ines:** So the first repository gets mounted again.

**Tomasz:** Yes, and Managed Agents caches repositories mounted this way. A later session using the same repository starts faster.